**Do my own Skills need a different request format from Anthropic's ready-made ones on the Claude API?**

They don't. Agent Skills are packages of instructions and resources that Claude uses when relevant, and the Claude API accepts two kinds: the pre-built ones that Anthropic provides for document tasks, and custom ones that you create. In a Messages API request both are enabled the same way. You add each Skill to `container.skills` and give its `type` and its `skill_id`.

A spreadsheet task using the pre-built `xlsx` Skill and a task using a Skill you uploaded yourself both rely on that same `container.skills` list. In either case the request must also include the code execution tool, since the Skills run in its container.